First-contact resolution rate and CSAT (customer satisfaction) scores show how ticket routing, including routing with Claude, turns out for customers. First-contact resolution rate is the percentage of tickets resolved in the first interaction. Industry benchmarks typically range from 70 to 75 percent, and top performers reach 80 percent or higher. CSAT scores, often collected through post-interaction surveys, reflect happiness with the support process. Aim for 90 percent or higher; top performers often reach at least 95 percent.